A wait for a slow tool can end three ways: a result arrived, time ran out, or nothing was running. With async tools on the Claude Messages API, the application tells Claude which, in text such as "A result arrived.", "No news. The wait ended after N seconds." or "No call is running." The `user` message puts answers to the latest response's calls ahead of final results for earlier running calls. The state text is the content of a plain `tool_result` for the `wait` call.

```python
# Python; the two IDs come from Claude's tool_use blocks
{"role": "user", "content": [
    {"type": "tool_result", "tool_use_id": wait_id, "content": "A result arrived."},
    {"type": "tool_result", "tool_use_id": tests_id, "content": "227 passed, 1 failed (test_login)"},
]}
```